**Wait time after hitting a rate limit, OpenAI client to Claude**

*Hard-coded sleep, or are there headers for this?*

Headers exist, so a fixed sleep isn't your only option. The Claude API's OpenAI SDK compatibility layer fully supports three OpenAI headers about timing:

- `retry-after`
- `x-ratelimit-reset-requests`, the reset header for the request limit
- `x-ratelimit-reset-tokens`, the reset header for the token limit

Retry code written around those names can keep them when you change the base URL to `https://api.anthropic.com/v1/`. Be careful with the neighboring ceiling headers, though: `x-ratelimit-limit-requests` and `x-ratelimit-limit-tokens` are not returned, and those values arrive in `x-ratelimit-requests` and `x-ratelimit-tokens` instead.